**Q: My understanding is that what an @Claude session can access comes from settings an admin layers together on claude.ai. Is that right?**

Yes. According to the config-guide skill in the claude-tag-troubleshoot plugin, @Claude (the agent that answers when you tag `@Claude` in a connected chat surface) is configured through a small set of layered objects in the claude.ai admin settings. Those objects are agents, agent scopes and identity profiles, together with the presets, connections, repos and instructions attached to them.

The skill states the consequence in one sentence: "The layering decides what any given session can see and do." So the view and the abilities of a particular @Claude session follow from how these objects are stacked in the admin settings.